Failures in a PHP tool reach Claude on their own: an exception from the `run` closure is caught and delivered as a tool result carrying `is_error: true`. That is the default in the beta tool runner of Anthropic's PHP SDK for the Claude API, which automates tool execution. A developer who wants to look at that error content or swap in different wording finds that results are not currently exposed before they are appended. The way around the limit is the manual pattern built on `pushMessages()`.